poppler-utils is what to install when Claude Code's Read tool fails on a PDF page range with the message `pdftoppm is not installed`. The installation depends on your platform:

```bash
# macOS
brew install poppler

# Debian and Ubuntu
apt-get install poppler-utils
```

On Windows and other platforms, install a poppler build that puts `pdftoppm` on your `PATH`.